**Q: I have a vector chart as SVG markup. Will it render from a Claude Code mod everywhere, terminal included?**

Not everywhere. The `Svg` element draws an SVG document in the Desktop app and the VS Code extension. In the terminal, a pane that returns only an `Svg` opens empty. Put your markup in `source`, alongside `alt`, `width` and `height`:

```javascript
Svg({
  alt: 'Three bars of rising height',
  width: 120,
  height: 60,
  source:
    '<svg xmlns="http://www.w3.org/2000/svg" viewBox="0 0 120 60"><rect x="10" y="40" width="20" height="20" fill="#2e7d32"/><rect x="50" y="25" width="20" height="35" fill="#f9a825"/><rect x="90" y="5" width="20" height="55" fill="#c62828"/></svg>',
})
```

This example draws three bars of rising height in those two apps. If terminal users also run your mod, return a different element tree for them after checking `e.surface`.